The Activity Feed, the event log of Anthropic's Compliance API, keeps 6 years of an organization's activity. It is a record of who did what and when, covering events such as authentication, file uploads, and administrative actions. A newly generated event becomes queryable within 1 minute of occurring. The 6-year span is a retention limit, and the feed reaches back at most to the point when the Compliance API was first enabled for the organization, with Access Transparency events as an exception.